The scribe skill of the Zoom plugin, a partner-built plugin in Anthropic's knowledge-work-plugins GitHub repository, includes an API reference for Zoom AI Services Scribe, Zoom's transcription API. That reference gives `https://api.zoom.us/v2` as the base URL. It names two canonical sources: the OpenAPI JSON at https://developers.zoom.us/api-hub/ai-services/methods/endpoints.json and the docs overview at https://developers.zoom.us/docs/ai-services/scribe/. The file itself is `partner-built/zoom-plugin/skills/scribe/references/api-reference.md`.